# One audit scope or two specific scopes: a comparison

Consider a reporting tool that reads two kinds of data from the Claude Compliance API: the Activity Feed at `GET /v1/compliance/activities`, and organization data. Two sets of scopes, the named permissions that a key carries, let those reads succeed.

**Specific scopes.** The Activity Feed accepts `read:compliance_activities`. Organization data accepts `read:compliance_org_data`, which authorizes the organizations, roles, groups and effective-settings endpoints, along with the Security posture endpoint. A key with both scopes covers the tool's reads.

**The audit scope.** `read:org_audit` is read-only and covers every Compliance API read endpoint. It stands in for `read:compliance_activities` on the feed and for `read:compliance_org_data` on the organization endpoints, which is why read endpoints list it in their 403 messages. Its coverage is stated for reads; delete endpoints require their own scope.

**A scope that covers neither.** A key with only `read:compliance_user_data` fails both kinds of read with a 403 `permission_error`. An organization-data endpoint answers:

```text
Missing required scopes. Got: ['read:compliance_user_data'] Needed one of: ['read:compliance_org_data', 'read:org_audit']
```

The Activity Feed gives the parallel answer and names `read:compliance_activities`.

**When the choice is made.** For a Compliance Access Key (`sk-ant-api01-...`), scope selection happens once, at creation. A team that picks only `read:compliance_activities` and later wants role data cannot extend the key and must create another one. Listing the endpoints the tool will call before creating the key avoids that replacement.

**A substitution that fails.** When an organization-data endpoint returns the 403 shown above, the repair is a new Compliance Access Key with `read:compliance_org_data` selected. Switching to a Console Admin API key (`sk-ant-admin01-...`) does not solve it.